**Q: I've handled software procurement for years. My understanding is that we can buy Claude for Government straight from Anthropic without first setting up anything with a cloud provider. Is that right?**

Yes, that's right. Procurement officers can contract with Anthropic directly for Claude for Government, and they can award on general-availability terms, since Anthropic announced on September 30, 2026 that the platform was generally available to federal and state agencies. Anthropic also states that agencies do not need a separate cloud-provider relationship to get started. Claude for Government is Anthropic's platform that delivers Claude's coding and agentic work capabilities through a FedRAMP High authorized environment, and an agency can make the contract for it with Anthropic itself.